Support staff at a bike-rental company use an agent that keeps notes between conversations. A contractor can browse those collections of notes, but an attempt to start a new collection fails with HTTP 403.

Those collections are memory stores, and Claude Models on Google Cloud (Anthropic managed) guards them with six Google Cloud IAM permissions. The contractor holds `roles/claude.viewer`, which includes only the two read-only ones: `memoryStores.get` and `memoryStores.list` (`GET /v1/memory_stores`). The other four need `roles/claude.user` or `roles/claude.admin`:

| Permission | Example route |
| --- | --- |
| `memoryStores.create` | `POST /v1/memory_stores` |
| `memoryStores.update` | `POST /v1/memory_stores/{memory_store_id}` |
| `memoryStores.archive` | `POST /v1/memory_stores/{memory_store_id}/archive` |
| `memoryStores.delete` | `DELETE /v1/memory_stores/{memory_store_id}` |

Granting `roles/claude.user` on the Google Cloud project clears the error. It also lets the contractor change, archive and delete stores.